### Steps for "This organization already has an active connection"

**Asked by an on-call engineer:** Ticket shows `user_profile_already_linked` with that description from Claude linked billing (beta). Walk me through it?

**Answer:** The customer's organization is already connected through another of your user profiles. Open platform.claude.com/customers/user-profiles and look for a second profile of this customer shown as **Linked**. Anthropic doesn't display which organization a profile links to, so ask the customer to confirm that it's theirs.

If you find one, either bill through it, or unlink it and send the customer to approve again with the refused profile. If none of their profiles is linked, the person might have selected an organization belonging to another of your customers. Send them to approve again and ask them to check their selection.